**Side by Side: A Product Manual and a Daily Price Sheet in the Claude Files API (Java)**

A shop's support application gives Claude two PDFs. The product manual is consulted all year, while the price sheet is replaced every morning. Both go through `client.files()` in the Claude Java SDK (2.56.0 or later, no beta header), and the uploads differ by one builder line.

The manual is uploaded with no expiry and then referenced in a document block, the part of a message that points to the file:

```java
FileMetadata meta = client.files().upload(
    FileUploadParams.builder()
        .file(Paths.get("/path/to/doc.pdf"))
        .build());

DocumentBlockParam doc = DocumentBlockParam.builder()
    .fileSource(meta.id())
    .build();
```

The price sheet gets a one-day lifetime, and the code prints its ID and expiry:

```java
FileMetadata temporary = client.files().upload(
    FileUploadParams.builder()
        .file(Paths.get("/path/to/doc.pdf"))
        .expiresInSeconds(86400L)
        .build());
System.out.println(temporary.id() + " " + temporary.expiresAt());
```

| Question | Manual | Price sheet |
|---|---|---|
| Is `expiresInSeconds` set? | No | Yes, `86400L` |
| Which ID does a message use? | `meta.id()` | `temporary.id()` |
| What happens to a message sent two days after upload? | No expiry applies | It fails, because the file has expired |

The price sheet's extra line is a lasting decision. Its expiry cannot be lengthened or shortened after the upload, so the application has to stop referencing yesterday's ID once the day is over. The expiry is also not a guaranteed-deletion control, and the shop should not treat it as one.

Both samples read from disk only for convenience. If the price sheet is generated in memory, `.file(byte[])` accepts its bytes, and if it arrives as a stream, `.file(InputStream)` accepts that. The other lines stay the same.